**What levers does prompting give me for getting steadier output from the Claude API? A short list is fine.**

There are four prompting techniques for making Claude's responses more consistent:

1. **Specify the exact output format**, using JSON, XML, or a custom template.
2. **Prefill the response**, which means writing the start of the `Assistant` turn yourself. Claude 4.6 and later models and Claude Mythos Preview don't support prefilling.
3. **Constrain with examples** by showing the output you want. This is more effective than abstract instructions.
4. **Ground answers in retrieval.**

One case sits outside the list. If the output is JSON that has to follow a schema, use the structured outputs feature rather than these techniques, unless you need more flexibility than a schema allows.